**.gitignore and customization discovery in Claude Code**

.gitignore stopped affecting how Claude Code discovers certain customizations in version 2.0.28, released on October 27, 2025. Three kinds were covered: custom slash commands, subagents and output styles. From that release, the discovery of these items no longer respected .gitignore, which it had respected before the change.